**Annotated run: one night of a Compliance API cleanup queue**

A scheduled worker pages through resources with the Claude Compliance API, queues some of them, and deletes the queued items. Five calls failed during one run, and each needed a different response.

**Failure 1, a 429 Too Many Requests while fetching a page.** The worker read `retry-after`, slept for that many seconds, and repeated the call. Its pagination cursor stayed in place.

**Failure 2, a 404 Not Found whose message named the queued resource.** Such a message usually means that the resource was deleted or never existed, so the worker dropped the item and did not retry. "Usually" matters here, because some 404s mean something else.

**Failure 3, a 409 Conflict on a delete.** The request clashed with the resource's current state. The worker set the item aside, an engineer resolved the conflict by detaching child resources, and only then was the delete retried.

**Failure 4, a 403 Forbidden on a file delete.** A 403 normally points to a missing scope (a permission carried by the key) or the wrong key type, fixed by creating a key with the scope or using the right type. For project and file deletes there is another possibility: organization settings refused the delete. The worker flagged the item for a person and made no automatic retry.

**Failure 5, a 401 Unauthorized near the end of the run.** This status means that the key is unrecognized, deactivated or expired. The worker stopped, and the run resumed once the key had been replaced. Re-enabling a key is the other remedy for a 401.